`block_binding`, a field under `thinking` in a Claude API request, is accepted only together with a beta header:

```
anthropic-beta: thinking-binding-controls-2026-08-01
```

Without that header, the response is a 400 reading `block_binding: Extra inputs are not permitted`. The controls beta is not offered everywhere. Where it is missing, remove `block_binding` and fall back on strip-and-retry, which means deleting the affected thinking blocks from the history and sending the request again.